A `resources/read` request in the Model Context Protocol (MCP) names one `uri`, but its response is not limited to one item. Under the 2026-07-28 specification, a server MAY return multiple resource contents for a single request. Reading a directory resource is one example: the server could answer with the contents of several files. The result carries these items in its `contents` array.